Whoever makes the API calls to Claude Models on Google Cloud (Anthropic managed) has to be both permitted and authenticated. Take a developer who tests from a personal Google account and later deploys under a service account: each of those identities makes calls, so each must meet both requirements. Permission comes from an IAM grant made at the level of the Google Cloud project, and the role to grant is `roles/claude.user`. Authentication relies on credentials set up for that identity, namely Application Default Credentials.